**What's the end-date parameter on `/v1/organizations/usage_report/claude_code`? I found `starting_at` and figured it has a partner.**

It has none. The Claude Code Analytics API endpoint accepts three request parameters:

| Parameter | Type | Required |
| --- | --- | --- |
| `starting_at` | string | Yes |
| `limit` | integer | No |
| `page` | string | No |

The name `starting_at` suggests the beginning of a range, but it selects exactly one day. You supply a UTC date formatted as YYYY-MM-DD, and the response holds metrics for that date alone. The other two control paging: `limit` sets records per page, and `page` carries the cursor from a previous response's `next_page`.

```bash
curl "https://api.anthropic.com/v1/organizations/usage_report/claude_code?\
starting_at=2025-09-08" \
  -H "anthropic-version: 2026-10-21" \
  -H "x-api-key: $ANTHROPIC_ADMIN_KEY"
```

To cover more dates, request each date separately.